**Inspecting a submission before deciding on it**

Before approving a skill or plugin in a Claude Team or Enterprise organization, a reviewer can read all of its files, check the scan result, and see the planned offering. Updates come with the differences from the version that is currently published, and as many as three similar existing items may be flagged, each linked and explained. The list view gives the submitter, the item type, the security scan result and the status. All of this is on the "Requests" tab under Organization settings > Plugins & skills.